A systems administrator at a university manages lab computers where Claude Code should always go through the organization's Claude apps gateway. His managed settings contain the gateway address in `forceLoginGatewayUrl`, but some machines still hold a student's personal claude.ai login or an old API key, and he has been clearing those by script.

Claude Code 2.1.265, released September 8, 2026, changed how such machines start. A machine with `forceLoginGatewayUrl` in its managed settings became a Claude apps gateway session from startup, the same way as a machine with `forceLoginMethod: "gateway"`. A leftover claude.ai login or API key is not used on these machines. With 2.1.265 or later installed, which `claude --version` confirms, the stray credentials no longer decide how a lab session connects.